**I figured a staff engineer at Ramp would load Claude Code with plugins and MCPs. Is that how Austin Ray works?**

It's close to the opposite. Ramp Staff Software Engineer Austin Ray told Boris Cherny on Office Hours that he uses a pretty vanilla iTerm2 setup, no IDE these days, and as many panes as his monitors can handle. His Claude Code configuration is barebones: not a lot of plugins, skills or MCPs, and a pretty simple CLAUDE.md. He said Cherny's Twitter posts inspired the vanilla setup, and he thinks it is the best way to learn the models. Ray does make a good amount of use of subagents and adversarial review.